A colleague's screenshot shows an **API credits** section on the claude.ai billing page. Noor, who is building a crossword clue generator on the Claude API, opens the same page on her own account and sees nothing of the kind. She clears her cache and tries another browser.

The likely explanation is eligibility. Subscribers who aren't eligible for the monthly Claude API credits don't see API credits in their settings page at all.

She can check the conditions quickly. The plan has to be Max, Ultra, or Team, since Free, Pro, and Enterprise are excluded. It has to be active and in good standing, and a new subscriber can claim only after 7 days on an eligible plan. If Noor believes she meets all of this and the section is still missing, her next step is to contact support at support.claude.com.